**A summary field that types itself out on one platform and not on another**

Picture a `summary` field holding several paragraphs. On the Claude API it usually flows in word by word after the opening 200 bytes, yet on Amazon Bedrock or Claude Models on Google Cloud (Google managed) the whole text can appear in a single piece. Both results are expected when streaming JSON outputs, the structured outputs feature configured with `output_config.format`, so the display code should handle either one.